`BetaFederationRule` is the object that the Claude API's beta Get Federation Rule endpoint returns. It represents an authorization rule binding an external OIDC identity to Anthropic. In the example 200 response, the object's `type` field is `"federation_rule"`, shown here in an excerpt:

```json
{
  "id": "fdrl_01SDCCSbTxrXDpWc1phhtcfK",
  "name": "prod-deploy-pipeline",
  "type": "federation_rule"
}
```

Retrieving it takes an OAuth access token with the `org:admin` scope, as Admin API keys are not accepted.